**Plugins: signing in to the remote Microsoft 365 connector**

**Plugins** in Claude Desktop is where each user signs in to the remote Microsoft 365 connector, the Anthropic-hosted connector for Claude Desktop on 3P. After the organization has deployed the connector configuration, the user opens **Plugins**, finds Microsoft 365 under **From your organization**, and selects **Add**. The browser then opens the sign-in page of the organization's Microsoft Entra tenant. When the user has consented, Claude can use the connector in conversations.